**An old shortcut ran without being typed**

Lena, a backend engineer, wrote a shortcut file long ago in `.claude/commands/` that resets her local test database. Recently Claude Code ran it in the middle of a task, though she never typed it.

This is expected behavior. Custom commands in Claude Code have been merged into skills, the instruction files Claude can use when relevant. Existing `.claude/commands/` files keep working, and Claude can invoke them without the user typing the command.

Lena wants the reset to happen only when she asks. She edits the command file and adds this line to its frontmatter, the block of settings at the top of the file:

```yaml
disable-model-invocation: true
```

With that line in place, Claude no longer invokes the command on its own.